**No-project rows: the full list of six**

Rows with no project ID, in a beta Usage and Cost Analytics API report grouped by both project and project tag, hold these kinds of usage and cost:

1. Usage outside a project
2. Usage from products that don't record a project
3. Most usage from before reporting by project was available to the organization
4. Some usage that had no project assigned when it occurred
5. Some usage for projects that a person can't open
6. Part of each claude.ai Research run's cost